Midway through a refactor, a knitting-pattern marketplace switches from linking to stitch charts online to sending PNG charts generated on its own server. The developer changes the link field to a data field and wonders whether anything else belongs in the object.

One more field does. In a Claude API image block, the base64 source carries `media_type` next to `data`, and for a PNG file its value is `"image/png"`. The URL source pattern has no `media_type`; it holds only `type: "url"` and `url`. Here are the old and new blocks for the TypeScript SDK:

```typescript
// Before: chart at a web address
const linkedChart = {
  type: "image",
  source: { type: "url", url: "https://example.com/image.png" },
};

// After: chart bytes inside the request
const embeddedChart = {
  type: "image",
  source: { type: "base64", media_type: "image/png", data: imageData },
};
```

`imageData` comes from `fs.readFileSync("chart.png").toString("base64")`. Either block goes in a user message's `content` array in `client.messages.create`, for example with `model: "claude-opus-5-6"`.